**Daily debugging GitHub Action with Claude: what are the stages?**

The automated debugging workflow, a GitHub Action that monitors production and hands errors to Claude, runs in five steps:

1. **Setup:** the action checks out your repository, installs dependencies and sets up Claude.
2. **Log analysis:** the AWS CLI fetches CloudWatch logs from the last 24 hours.
3. **Error processing:** Claude analyzes the logs, removes duplicates and identifies unique errors.
4. **Fix implementation:** Claude attempts to fix each error by modifying the appropriate code.
5. **Pull request creation:** the fixes are committed and a pull request is opened automatically for review.